**Q: We run Claude Code self-hosted runners with `--push-outcome-on-release` and keep the disk between sessions to save time. Any gotchas?**

The Claude Code 2.1.345 notes (December 10, 2026) raised two. The more serious concerns resumed sessions on a kept disk: with `--push-outcome-on-release`, old copies of files can undo a teammate's work when you commit. The advice was to use a new disk for each session, so your disk reuse is the risky pattern. The second concerns timing. A slow push can hold its session for up to 15 minutes, and a runner should be given at least 110 seconds to stop, so check the shutdown time your infrastructure allows.